**The draft summary shown before the final step**

Study design, sample size, primary endpoint and study duration are the four details a user sees when deciding what to do with a finished protocol draft. All four values come from metadata. Beneath them appear the draft's path, `waypoints/02_protocol_draft.md`, and the file's size given in KB. This summary heads the Protocol Completion Menu, displayed once Step 4 succeeds in the clinical-trial-protocol skill that Anthropic publishes in its anthropics/healthcare GitHub repository.